**Comparing the search criteria of the RocketReach connector for Claude**

RocketReach's Claude marketplace listing describes three searches that produce lists, and each uses a different set of criteria.

| Task | Criteria named |
|---|---|
| Prospect and lead lists | title, seniority, department, location, skills, years of experience, company size, revenue, industry |
| Recruiting candidates | title, skills, experience, education, location |
| Companies matching an ideal customer profile | industry, headcount, revenue, funding, growth, location, tech stack |

The two people-focused searches overlap on title, skills, experience and location. They differ at the edges. Lead lists add seniority and department, plus three traits of the employer: its size, revenue and industry. Candidate sourcing is the only one of the three for which education is named.

The company search is built around the ideal customer profile, meaning a description of the businesses a seller most wants to reach. It shares industry and revenue with lead lists, but funding, growth and tech stack appear only in its criteria. Location is the single criterion named for all three.

Searching for companies is distinct from retrieving a company profile. A search narrows a field by criteria, while a profile reports on one company. The profiles that RocketReach returns cover description, industry, employee count, revenue, founded year, tech stack and social links. Industry, revenue and tech stack therefore serve both as things to search by and as fields to read afterwards.